Amara's support platform offers hundreds of troubleshooting playbooks to AI clients. Her server finds a playbook only if it appears in the catalog, and she cuts catalog pages at a fixed size, sometimes midway through one playbook's file list.

Under the MCP Skills extension (`io.modelcontextprotocol/skills`), each playbook is a skill (a `SKILL.md` file plus supporting files), and both habits need fixing. Servers MUST support direct lookup independently of listing. `skills/list` MAY be empty or partial, but `skills/get` MUST answer for every skill the server serves, since a URI can come from a user, another skill, or server instructions.

Each skill entry is also atomic: its manifest, the list of the skill's files, MUST NOT be split across pages. Amara should break pages only between entries and resolve `skills/get` against all served skills, listed or not.